**`inferenceIdpOidc`**

`inferenceIdpOidc` configures identity provider sign-in for Claude Desktop on 3P with Amazon Bedrock. It applies to organizations that run an authenticating proxy in front of Amazon Bedrock. Users sign in with the organization's identity provider, and the proxy then calls Amazon Bedrock using its own AWS credentials. Per-user identity therefore lives at the proxy. Devices have no prerequisite under this approach.